The working session is the regular meeting of the Model Context Protocol (MCP) Interceptors Working Group, the group standardizing how context operations are intercepted, validated, and transformed. It is held biweekly and lasts 60 minutes. Its purpose is technical discussion and proposal review. The group's leads decide meeting logistics and scheduling autonomously.